# Questions and answers: class names in the Claude Agent SDK for Python

**Which class holds configuration?**
`ClaudeAgentOptions` carries the configuration options.

**An older project uses `ClaudeCodeOptions`. Is that the same class?**
That name comes from the Claude Code SDK, which covers versions before 0.1.0. It was renamed to `ClaudeAgentOptions` at version 0.1.0 of the Claude Agent SDK for Python.

**What else changed at 0.1.0?**
The release mixed breaking changes with new features. It merged system prompt configuration, made settings control explicit, and introduced programmatic subagents and session forking.

**What are the message types?**
There are four main ones: `AssistantMessage`, `UserMessage`, `SystemMessage` and `ResultMessage`.

**What are the content blocks?**
The main block types are `TextBlock`, `ToolUseBlock` and `ToolResultBlock`. `ToolResultBlock` is a content block and `ResultMessage` is a message type, despite the similar names.

**Which exceptions can be imported from `claude_agent_sdk`?**

| Class | Meaning |
|---|---|
| `ClaudeSDKError` | The base error |
| `CLINotFoundError` | Claude Code is not installed |
| `CLIConnectionError` | Connection issues |
| `ProcessError` | The process failed, with the exit code in `e.exit_code` |
| `ResultError` | The run ended with an error result |
| `CLIJSONDecodeError` | JSON parsing issues |

**Which exception gives a failed process's exit code?**
Catch `ProcessError` and read its `exit_code` attribute.

**How are `ResultError` and `ProcessError` related?**
`ResultError` is a subclass of `ProcessError`, so a handler for `ProcessError` also matches it.

**Which error appears when a response can't be parsed?**
That case raises `CLIJSONDecodeError`, which is distinct from `CLIConnectionError`, the class for trouble with the connection.